**Q: The International Rescue Committee supports thousands of clinics, so I assume it just tells them all what data to record and in what format. Right?**

No. National ministries of health run most of the facilities the International Rescue Committee (IRC) supports, so the IRC can't control what data gets collected or how. Formats differ from country to country, and even between sites in the same region. In much of sub-Saharan Africa, the data begins in a paper register at the facility. Sometimes the numbers land in DHIS-2, a digital health system. More often they stay on paper until IRC staff transfer the aggregate numbers into Excel by hand, which is time consuming. Anthropic's case study on the IRC's use of Claude Enterprise describes this as the challenge the pilot addressed.